**The local surfaces of Claude Code**

Claude Code is one engine offered through several surfaces: the CLI, Desktop, VS Code, JetBrains, the web, and mobile. A surface is the interface through which you work with that engine, and each one is tuned for a different working style. This passage covers the four that run local sessions.

The CLI is the most complete surface for terminal-native work. It fits terminal workflows, scripting, and remote servers, and it carries the full feature set, the Agent SDK, and third-party providers. Computer use, which lets Claude open apps and control your screen, is available in the CLI on macOS with a supported plan. Scripting and the Agent SDK exist only in the CLI.

Desktop and the IDE extensions give up some of those CLI-only features in exchange for visual review and tighter editor integration. Desktop is suited to visual review, parallel sessions, and managed setup. It has a diff viewer and an app preview, plus computer use with a supported plan.

The two IDE extensions keep you in your editor. In VS Code, you get inline diffs, an integrated terminal, and file context without switching to a separate terminal. In IntelliJ, PyCharm, WebStorm, and other JetBrains IDEs, you get a diff viewer, selection sharing, and a terminal session.

One project can use several surfaces. Local sessions in the CLI, Desktop, and the IDE extensions all read the same settings, `CLAUDE.md`, and `.mcp.json` files. A newcomer who is unsure where to begin can install the CLI and run it in a project directory. Someone who prefers to avoid a terminal can start with Desktop, which puts a graphical interface on the same engine.